Why would the first part of an agent's reply be missing from a program's output? In Claude Managed Agents (beta), a late connection can be the cause. If the agent emitted events while the client had no connection open, those events never arrive over the connection made afterward, because it carries only what happens from its opening onward. That connection is the session's SSE (server-sent events) stream, which Go SDK code obtains from `client.Beta.Sessions.Events.StreamEvents`.

```go
stream := client.Beta.Sessions.Events.StreamEvents(ctx, session.ID, anthropic.BetaSessionEventStreamParams{})
```